**How do I keep Agent Skills instructions from being removed during context compaction?**

Context compaction is the truncating or summarizing of older messages when the context window fills up, and two approaches are common for shielding skill content from it.

The first is to flag skill tool outputs as protected, so your pruning algorithm skips over them. The second relies on structured tags: if your dedicated activation tool wraps its result in something like `<skill_content name="pdf-processing">`, the harness can use those tags to identify skill content and preserve it when it compacts.

Either way, the aim is that skill instructions survive for the session, because dropping them degrades the agent's performance without raising an error.